**Q: A teammate says thinking on Claude Haiku 5.5 is opt-in, and another says it can never be switched off. Who's right?**

Neither of them. Claude Haiku 5.5 uses adaptive thinking, where the model itself determines when and how much to think, and it is on by default. A request that says nothing about thinking still gets it.

Switching it off is possible under one condition: effort must be at `high` or below. In that range you can send:

```
thinking: {"type": "disabled"}
```

If the goal behind disabling it is lower latency or lower spend, there is a better control. Setting the `effort` parameter is the better way to trade response quality against speed and cost on Claude Haiku 5.5, and setting it is optional.